After a clean compile, Devon, who supports a fitness studio's live classes, wants to start his bot for the first time. He has a signed token ready but is unsure what to set up and in which order the arguments go.

The Zoom plugin's Video SDK session-join example for Linux first adds the SDK's library folder to the library search path, then launches `ZoomVideoSDKBot` from the `bin` directory:

```bash
export LD_LIBRARY_PATH=$LD_LIBRARY_PATH:../lib/zoom_video_sdk
./ZoomVideoSDKBot "test-session" "Linux Bot" "$JWT_TOKEN"
```

The arguments are the session name, the user name the bot joins under, and the JWT, a token generated from the SDK key and secret. All three are needed; with fewer, the example's `main.cpp` prints a usage line and exits.